**Q: I saved the hash from an earlier approval, so I assumed `--accept-command` would keep working for that plugin forever. Now Claude Code is showing me the install command again. Why?**

The hash is not a permanent approval. The `sha256` you give to `claude plugin install --accept-command` (Claude Code v2.1.271 or later) counts as acceptance only for one combination: that exact marketplace-declared command, that plugin, and that marketplace catalog. If any of the three changed after the command was displayed, Claude Code doesn't accept the hash and displays the command again.

The change doesn't have to predate your run. If the install's own marketplace refresh fetches a change, that also invalidates the hash.